The intended reader of a skill is another instance of Claude, and that decides what the author should put in it. Useful content is whatever would be both beneficial and non-obvious to Claude: procedural knowledge, details specific to the domain, and assets that can be reused. This principle opens the editing stage, Step 4 of the Skill Creation Process, in the skill-creator guide kept by the plugin-dev plugin in anthropics/claude-plugins-official.